The founder of a podcast show-notes generator is used to services where she tops up a wallet in advance. She writes a reminder to check the remaining balance weekly so that the product never runs dry, then can't find any balance to check.

Claude Platform on AWS, Anthropic's Claude platform accessed through an AWS account, has none. Billing runs through AWS Marketplace, and usage is denominated in Claude Consumption Units (CCUs). Consumption is metered hourly and invoiced monthly in arrears, meaning after the usage has happened, on her AWS bill. A CCU is not a prepaid credit, and there is no CCU balance and no commitment.

She drops the top-up reminder. To follow costs, she uses the **Cost** page in the Claude Console for breakdowns by model and workspace, while AWS Cost Explorer shows the aggregated CCU line item.